# Questions and answers on surveys, role members and data requests in the Zoom Accounts API

These answers follow the Zoom Accounts API inventory in the rest-api skill of the Zoom plugin, part of Anthropic's knowledge-work-plugins repository. An operation ID is the name attached to one HTTP method on one path.

**Can the Survey Management group create or change a survey?**
It lists no such operation. All four of its operations are `GET` calls: `getAccountSurveys` at `/surveys` gets surveys, `getSurveyInfo` at `/surveys/{surveyId}` gets survey info, `getSurveyAnswers` at `/surveys/{surveyId}/answers` gets survey answers, and `getSurveyInstancesInfo` at `/surveys/{surveyId}/instances` gets survey instances.

**How does an integration see who is in a role?**
It sends `GET /roles/{roleId}/members`, whose operation ID is `roleMembers`.

**Which calls assign and unassign a role?**
Assigning is `AddRoleMembers`, a `POST` to `/roles/{roleId}/members`. Unassigning is `roleMemberDelete`, a `DELETE` to `/roles/{roleId}/members/{memberId}`, which also names the member.

**Are data export and data deletion requests created through separate endpoints?**
Both go through one. `POST /data_requests/requests`, operation ID `CreateDataAccessRequest`, creates a data export or deletion request.

**Where is the history of those requests?**
It is on the same path with a different method. `GET /data_requests/requests` lists data request history and carries the ID `GetDataRequestsHistory`.

**Which operation supplies a download link?**
`DownloadfilesfromDataRequest` does. It is a `GET` on `/data_requests/files/{fileId}/url` and gets the download link for a data access request file. The capitalization of that ID is irregular, with "files" and "from" in lowercase.